**Showing a reply as it grows without a visual jump**

To display a Claude Managed Agents reply while it is being written, a client must merge speculative `event_start` and `event_delta` previews into a single `agent.message` snapshot that keeps growing. Later the buffered event carrying the same id replaces that snapshot, and the shared id keeps the rendered part steady. The SDK function that does the merging is `accumulateManagedAgentsEvent`, which Anthropic's road trip planner quickstart (`managed-agents/roadtrip-planner`) executes browser-side.